**Removing a system the business does not have**

A referral surface with no cart, or a store with no order tracking, should not leave its Claude commerce agent with tools for something absent. Moving the dependent flows into `skills/_staged/` takes care of the skills, while one config setting strips the tools, the prompt lines and the grounding rule across all three runtimes. Listing edits, inventory, pricing and campaigns can be removed from the merchant agent the same way. In Anthropic's commerce-agents repository, that setting is the relevant `enable_*` switch, turned off.